**Writing a script to compare back-to-back Claude API payloads for prompt-cache debugging. Anything I should normalize first?**

Yes: delete every `cache_control` marker from both payloads before you run the comparison. These markers set the cache breakpoints, and in a multi-turn conversation the usual pattern places one on the last block of the newest turn:

```json
"cache_control": {"type": "ephemeral"}
```

Because that marker advances each turn, adjacent requests always disagree about where it sits. Left in, it shows up as a false alarm in every diff. It does not invalidate anything, since a block that carried the marker on an earlier request still counts as a cache hit. With the markers gone, the first difference inside the shared prefix is the real invalidator.